**Refresh token events that call for linking a customer again**

A refresh token in Linked billing, part of Claude Platform OAuth (beta), exists when the customer approved `offline_access`, and it expires after 1 year. Link the customer again when that token is close to its expiry, when you lost it, or when it leaked. Do the same if you lost the code exchange's response. Changing the operator service account also requires relinking, if you use this customer's OAuth tokens.